After long pairing sessions, Diego scrolls back through the conversation to count how far things have gone and guesses at how much room is left. He wants a Claude Code mod to report this on request.

The `$.session` namespace of the mods API, which hooks receive as `$`, holds what he needs. `$.session.messages()` returns the transcript as a list of `{ role, text, toolUses }` items. `$.session.usage()` returns context window use and plan limits. The namespace also gives the working directory, the model, and more. This JavaScript hook answers a `/recap` command that the mod registered at session start:

```javascript
on('command.run', { command: 'recap' }, async ($, e) => {
  const messages = await $.session.messages()
  return { text: messages.length + ' messages so far' }
})
```

Diego can add a `$.session.usage()` call to replace his guess about remaining room.